# Reading a registration script, argument by argument (Python SDK)

The script below registers a customer's Amazon S3 bucket for Enterprise Frontier Safeguards (EFS) through the Claude Platform Admin API. During the beta, the organization talks to its Anthropic account team before running it.

```python
import anthropic

client = anthropic.Anthropic()

storage = client.beta.organization.external_storage.create(
    display_name="Example Co retention",
    user_profile_id="uprof_011CZkZCu8hGbp5mYRQgUmz9",
    provider_config={
        "type": "aws",
        "account_id": "444455556666",
        "bucket_name": "exampleco-claude-retention",
        "region": "us-east-1",
    },
)

print(f"id: {storage.id}")
print(f"status: {storage.status.type}")
```

**The client.** It must authenticate with the credential that the Admin API steps for customer-owned storage describe for Amazon S3 requests. The credential used for customer onboarding calls is the wrong one, both for this call and for the later activation.

**`display_name`.** Here it labels the destination "Example Co retention".

**`user_profile_id`.** This argument ties the bucket to one customer. Connection time is the only time to set it, so an omission can't be repaired with a later addition, and other customers' data can end up in a bucket that has no profile.

**`provider_config`.** The type is `aws`, and the other three values come from the customer: the AWS account ID, a new bucket name and the region.

**The two print lines.** The returned object exposes `storage.id` and `storage.status.type`.

The script registers the bucket and leaves its creation to the customer. Next, the organization gets the setup file and its commands from the Claude Console and passes them to the customer to run. The Console is the supplier on the other route too: an admin who uses the **Connect storage** dialog box finds the customer's material at **Create in AWS**.